After a dependency upgrade, a birdwatching trip planner stopped returning half-finished web research, and its developer wonders whether the retry wrapper around the SDK's automatic tool loop still does anything.

That loop is the tool runner (beta) in the Claude SDKs. A `pause_turn` stop reason appears when the Claude API's loop for server-side tools, such as web search or code execution, reaches its iteration limit. The Python tool runner resumes such turns by itself from `anthropic` 1.1.0, and the TypeScript tool runner does so from `@anthropic-ai/sdk` 0.121.0. On those versions the wrapper is unnecessary.

One setting deserves a second look: every resume counts toward `max_iterations`, so a research task that pauses several times uses up part of that allowance. Earlier releases behave differently, ending the runner on the paused turn without an error, and need a manual loop for it.